Declined requests from two places land in one retry queue at a locksmith-supply retailer: the live product assistant and the overnight catalog job. The developer plans to drain the whole queue as a single bulk job on a different model.

Refusals don't resume through the Claude API's Message Batches, even with Resumable Messages (beta header `resumption-2026-10-08`) enabled on a model such as `claude-opus-5-6`. A refusal inside a batch has no resumption token, so the catalog items have nothing to send back and need the retry procedure for refused batch requests instead.

The live items differ. A refusal on `/v1/messages` can return an `available_on_other_model` token for retrying on another model. A batch doesn't accept that token, so the retailer has to send it to `/v1/messages`. The queue should be split according to where each refusal came from.